If an agent's answer is headed for a database, a UI component or a piece of application logic, it needs to arrive as typed data. A Claude Agent SDK agent doesn't supply that unless asked, since its default response is free-form text, a format suited to a chat conversation and not to programmatic use. The feature to choose in this case is structured outputs, where the developer defines the shape of the data and the agent's final result comes back as validated JSON in that shape.